Every Friday, a release coordinator named Dami pastes the same twelve-step checklist into Slack before asking Claude to help ship a build. He wants Claude to know the procedure already.

Claude Tag handles this with plugins and skills, which are instructions that teach Claude how to use a tool or follow a process. A plugin bundles one or more skills, so a skill for the release procedure could sit in a plugin alongside related ones.

There are four places where plugins and skills are set: the **Skills and plugins** tab under **Claude's access**, a bundle, a skills repository, or the channel's Configure page. An Owner or a Claude Tag admin configures them. Dami, as a channel member, can add a plugin to his own channel unless an admin restricts editing.